**`thinking-binding-controls-2026-08-01` across a two-phase test**

`thinking-binding-controls-2026-08-01` is the Claude API beta header value sent in both phases of a prefix check test, which verifies that your code leaves content before thinking blocks unchanged. Both phases run through your own code. Phase one uses a session where Claude thinks, a deliberate change, and `"drop_block"`, so the response lists all invalid blocks and doesn't stop at the first. Phase two removes that change and runs real sessions with this on every request, so an edit by your code fails the build with a 400:

```json
{
  "thinking": {
    "type": "adaptive",
    "block_binding": {
      "prefix_mismatch_behavior": "error"
    }
  }
}
```